**Blocking connectors and Anthropic-provided MCP servers by URL**

A connector can be blocked by URL in Claude Code when the session receives the connector's own URL, which is the case in cloud sessions and on self-hosted runners; otherwise it must be denied by name. Anthropic-provided servers can be blocked the same way if their upstream URL is a match. Version 2.1.318 brought both under the URL entries of `deniedMcpServers`.